An architecture firm's specification assistant is headed for Microsoft Foundry, and its lead developer has settled on Claude Opus 5.6. The assistant must accept new drafting rules whenever a project switches materials mid-chat.

Mid-conversation system messages, meaning `role: "system"` entries appended to `messages` in the Messages API, deliver such rules without invalidating the cached prefix. Which models support them on Foundry depends on the hosting option:

- **Hosted on Anthropic:** includes Claude Opus 5.6, Claude Fable 5.2, Claude Fable 5.1, Claude Fable 5, Claude Mythos 5.2, Claude Mythos 5.1 and Claude Mythos 5, plus every model in the Azure list.
- **Hosted on Azure:** Claude Opus 5.5, Claude Opus 5, Claude Opus 4.8, Claude Sonnet 5.6, Claude Sonnet 5.5 and Claude Haiku 5.5, with no Fable model, no Mythos model and no Claude Opus 5.6.

Keeping Claude Opus 5.6 means choosing Anthropic hosting. On Azure hosting, Claude Opus 5.5 is a supported alternative.